**Inspecting Claude Office add-in data without changing it**

Looking at or copying a user's Claude Office add-in data can be done without altering Office: nothing there is modified, moved, or deleted, and the only place written to is an output folder chosen by the person running the export. Omitting all arguments gives a printout of what was found, as in this Windows call:

```powershell
.\scripts\export-addin-data.ps1                      # Windows: list
```

These read-only tools are the export scripts of Anthropic's `claude-for-msft-365-install` plugin.